Simulation jobs at a drone manufacturer take a while, so the internal app answers Claude's tool call immediately and delivers the real output later. The screening service stores results in a dictionary keyed by call, keeping only the first, and never examines the finished output.

That pattern is async tools: an application answers a call right away and sends the output after the conversation has moved on. In an Inference hooks transcript (the feature is for Claude Enterprise organizations only), each of those arrives as its own `tool_result` block, so several blocks can share one `tool_use_id`. The AI security server, which returns the allow or deny verdict, should collect a list for each ID. In Python:

```python
results = {}
for message in frame["messages"]:
    for block in message["content"]:
        if block["type"] == "tool_result":
            results.setdefault(block["tool_use_id"], []).append(block["content"])
```